Kofi answers the help inbox for a regional bank's budgeting app. He tracks which complaints have already gone to the developers in a spreadsheet, forgets to update it, and sometimes escalates the same message twice.

The email-agent demo in `anthropics/claude-agent-sdk-demos` shows a way to record this on the message itself. Its Actions Specification (v2) includes `forward_bugs_to_engineering`, an example TypeScript action, meaning an operation triggered with one click in the chat. After sending the forward, its handler labels the original email:

```typescript
await context.addLabel(emailId, "FORWARDED_TO_ENG");
```

The first argument is the `emailId` parameter identifying the customer's bug report, and the second is the label. Since the call comes after the awaited `context.sendEmail`, the label is applied only once the send step has finished without throwing. Kofi can look for `FORWARDED_TO_ENG` on a message instead of consulting his spreadsheet.